**Architecture decision record: running our release-notes agent**

**Context.** We are building an agent on Claude Managed Agents (beta) that drafts release notes, called through the first-party Claude API. Four choices were open.

**Decision 1: cloud sandbox.** The sandbox is where the agent's tools run. Anthropic recommends its cloud sandbox unless tools have to run on infrastructure that you control. None of ours do, so self-hosting was rejected. We will reopen the question only if a tool gains that requirement.

**Decision 2: federation for API access.** Our application will authenticate with a Workload Identity Federation rule that is enabled in one workspace only. This is the preferred method wherever it can be used. If a component cannot use federation, it gets an API key scoped to a single workspace.

**Decision 3: webhook alerts.** We will alert on three session events: a session goes idle, a session reaches its budget (its spending cap), and a session terminates. An idle alert is followed by a check of the reason the session went idle.

**Decision 4: the two optional measures.** Anthropic's security guidance labels two measures optional.

- *Offline review: adopted.* A job that we operate ourselves will run on a schedule and read the events of each session that went idle or terminated.
- *Organization IP allowlist: deferred.* It is worth considering for first-party Claude API users whose requests come from fixed public IP addresses they control. Ours do not yet, and addresses left off the list can be locked out.